**Questions and answers: the thinking behind Jamf's Claude rollout**

These answers follow Anthropic's case study of Jamf, the Apple device management and security company that deployed Claude Enterprise to its staff. The case study does not identify which Claude model version employees used.

**What does Jamf say it is trying to change?**
Melissa Dunham, Senior Director of Information Technology, described "a completely different mindset." In her words, the program is not just "go use a new tool" but "thinking differently about how you work, and what your time is actually for."

**How did Jamf intend to follow up on that?**
The plan was to close the year by asking each team, "what did you free up, and what did you do with it?"

**Is there a concrete case of freed time in routine work?**
Dunham pointed to a change in Jamf's hardware refresh cycle policy. The full communications package was drafted, reviewed, and finalized in about four hours, a scope that she said previously needed two to three business days. Review dropped from three rounds to one because the output quality was high enough.

**Does every employee hear the same message?**
No. The internal campaign works from four personas to meet people at their readiness level. Skeptics receive an intentionally low-stakes prompt: "You don't have to overhaul anything. Just try automating one thing you'd rather not do."

**What persuaded skeptics who handle a lot of reading?**
Staff with compliance reviews or policy research shifted quickly after seeing Claude process a 40-page document in seconds. Heavy document loads were the second most common conversion trigger, close behind communications drafting.